**Q: I asked an AI assistant to estimate our Claude API savings and it quoted per-model rates from memory. They looked plausible. Good enough?**

No. In a Claude API cost estimate, per-model prices always come from Anthropic's Pricing page and never from remembered rates, whether the memory is yours or an assistant's. Plausible-looking numbers don't meet that bar.

Have the assistant fetch the Pricing page and redo the arithmetic with what it finds there. The cost-optimization workflow requires that fetch before any savings are sized, together with the platform guide "Optimizing for cost and intelligence". The report's opening section then lists the pages fetched and their dates, which lets a reader see when the prices behind the estimate were read.